**My understanding is that Zoom Cobrowse privacy masking can hide any element I can target with a CSS selector, pictures and hyperlinks included. True?**

No. Privacy masking, the Zoom Cobrowse SDK feature that hides sensitive fields from agents through the `piiMask` setting, covers only some element types. According to the zoom-cobrowse-sdk skill in the partner-built Zoom plugin, text nodes, form inputs and select elements are supported. Images and links are both marked as not supported. So a selector such as `.pii-mask` in `maskCssSelectors` suits a text input or a dropdown, but masking should not be counted on for an image or a link.